**`mcp__easel__chart`: Claude Code's chart tool in Claude Desktop on 3P**

`mcp__easel__chart` is the name to add to the managed-configuration key `disabledBuiltinTools` to turn off charts drawn with Claude Code's own chart tool. In Claude Desktop on third-party (3P) 19.28495.1 or later, Claude can draw such charts in a Code session on a macOS or Linux device, or over SSH on a macOS or Linux host. A session on Windows or in WSL has no such charts.